**True or false: five claims about Keycloak and Managed Agents grants**

Each statement concerns Keycloak acting as the authorization server for the workload authorization grants signed by a self-hosted Claude Managed Agents deployment.

**1. Two MCP servers used by the same deployment can live in one realm.** False. In a shared realm, one MCP server can get a token that the other accepts. A realm holds one deployment's agents and one MCP server with one tenant. The operator lists just that server's full URL for the realm, and no other server may sit under its path.

**2. Clearing the first page of the Client scopes tab, apart from `basic`, finishes the cleanup of the deployment's client.** False. A second page lists `roles` and `web-origins`, and both have to go. **Full scope allowed** must also be turned off in the client's dedicated scope.

**3. An agent without a role can still receive a token.** True. Keycloak issues it anyway, and only the audience and scope checks stop it. That is why the MCP server's owner has setup work to do on the server.

**4. The deployment may refuse to save an agent that names the MCP server.** True, until the operator has set up their server. The administrator adds users for existing agents during setup, and adds users for new agents after the operator's server setup is done.

**5. An address that redirects to Keycloak is good enough.** False. Keycloak must be at an `https` URL with no redirect. Its clock and the clocks of the deployment's servers must also differ by less than 30 seconds. Have the deployment's issuer URL and key set file, and the MCP server's exact URL and scope names, before starting.